An idle session in a self-hosted Claude Managed Agents environment (beta) can lose its worker without closing. The next event you send, such as a user message, gets the session claimed by whichever worker takes it, possibly the earlier one, and the memory stores are downloaded once more. This is what follows when a session reaches the worker's idle limit. Reaching that limit is one of three triggers for a worker to finish with a session; the session ending and you stopping its work item are the other two.